**What kind of object does Get Slack Workspace return, and does it cover Enterprise Grid?**

*"We're on Slack Enterprise Grid, so our workspaces weren't each hooked up to Claude Tag by hand. Will the API still describe them, and what do I get back?"*

Yes, Grid-connected workspaces are covered. The beta Claude API call `GET /v1/organizations/claude_tag/slack_workspaces/{id}` returns a `BetaClaudeTagSlackWorkspace` object, which stands for a Slack workspace your organization has connected, either directly or by way of its Slack Enterprise Grid.

The settings on that object depend on how you ask. By default they are the ones the workspace stores. With the query parameter `include_inherited=true`, they are the ones that apply in the workspace after the organization's Slack defaults are taken into account.